**Q: `/explore-data` flagged a bunch of quality issues on my table. My read is that these are prompts to check, not proof that something is broken. Fair?**

Fair. The `/explore-data` skill of Anthropic's Data Analyst plugin describes its data quality flags as heuristic, meaning they come from rules of thumb. Its wording is that "not every flag is a real problem, but each is worth a quick look." Both halves matter: a flag does not confirm a defect, and the skill still advises checking every one. For example, the skill lists 0 among possible placeholder values and treats a suspiciously high frequency of a single value as a red flag. Either could be legitimate in your table, which a quick look can settle.